**Does referencing a `file_id` let me skip paying for the document's tokens?**

*I heard the Claude Files API is free, so I assumed uploading a PDF once makes it free to use in prompts.*

Only the file operations are free. Uploading, downloading, listing, getting metadata and deleting files carry no charge. Once a file's content is used in a Messages request, that content is priced as input tokens.

What the Files API spares you is re-uploading the content with each request: you upload once, receive a `file_id`, and reference it afterward. For budgeting, count the PDF's content as input tokens in the Messages requests that use it, and count nothing for the upload or for later list and delete calls.